**Getting C# code intelligence in Claude Code**

Developers who want code intelligence for C# projects while working in Claude Code, meaning features like code completion, diagnostics and symbol navigation, can get it through a language server integration. The Claude plugin marketplace on claude.com lists a plugin that connects a C# language server to Claude Code for this purpose. That plugin is named C# LSP, and its marketplace page sits at `claude.com/marketplace/plugins/csharp-lsp`.